A design student is mocking up a task board and needs the small colored tags and the round people markers on each card to look consistent. She has no numbers to start from. The Canopy build plan, a specification for a JIRA-like app kept in Anthropic's archived riv2025-long-horizon-coding-agent-demo repository, supplies them. Badges are pill-shaped: 20px high, with 4px 8px padding, a 10px border radius and 11px text at weight 500. Priority and status badges use their own colors, while label badges take the label's color at 15% opacity as the background. Avatars, the circles that stand for users, come in 24px (small), 32px (medium) and 40px (large) with a 50% radius. A 2px solid white border serves groups where avatars overlap, and initials are uppercase at weight 600.